An operations analyst greps a nightly review log, and multi-line finding summaries keep spilling across rows and breaking her searches.

The Claude Cookbook scheduled repository reviewer, a Claude Agent SDK recipe in Python, handles this with a helper named `clip()`. Findings arrive as free text, so the helper flattens each one before it reaches the log:

```python
TEXT_LOG_CHARS = 400

def clip(text: Any) -> str:
    printable = "".join(char if char.isprintable() else " " for char in str(text))
    flat = " ".join(printable.split())
    return flat if len(flat) <= TEXT_LOG_CHARS else flat[:TEXT_LOG_CHARS] + "..."
```

Unprintable characters become spaces, runs of whitespace collapse, and anything longer than 400 characters is cut and marked with a trailing "...". `Any` comes from `typing`. Each field then stays on one bounded log line that her tools can grep, and the marker tells her when a summary was shortened.